**Working outward from a generated file's identifier**

The identifier of a Skill-made document sits three levels down in a Claude Messages API response parsed by the Python SDK. Seen from the inside, `file_id` belongs to a `bash_code_execution_output` block. That block is an element of the `.content` list on a `bash_code_execution_result` object. The result, in turn, is the `.content` of a `bash_code_execution_tool_result` item in `response.content`. A comprehension can gather every ID that the Agent Skill produced:

```python
file_ids = [
    file.file_id
    for item in response.content
    if item.type == "bash_code_execution_tool_result"
    and item.content.type == "bash_code_execution_result"
    for file in item.content.content
]
```